# Code review: managed settings for a Claude Code gateway rollout

**The change.** An administrator proposes this managed settings file to route Claude Code through the team's LLM gateway:

```json
{
  "env": {
    "ANTHROPIC_BASE_URL": "https://llm-gateway.example.com"
  },
  "apiKeyHelper": "/usr/local/bin/get-gateway-key"
}
```

The description says the gateway requires a tenant header on every call, schedules requests by their class, serves `GET /v1/models`, and uses its own model names. The file covers the address and credential, but each of those traits calls for another variable in the same `env` block.

**Comment 1: tenant header.** Add `ANTHROPIC_CUSTOM_HEADERS`. It attaches extra HTTP headers to every API request, which is what a gateway needs when it demands a tenant or routing header each time.

**Comment 2: scheduling.** Since this gateway reads the gateway hint headers, add `CLAUDE_CODE_GATEWAY_HINT_HEADERS`. Those headers classify each request so the gateway can make routing and scheduling decisions. Developers need Claude Code v2.1.273 or later.

**Comment 3: model picker.** If you want the `/model` picker filled from the gateway, add `CLAUDE_CODE_ENABLE_GATEWAY_MODEL_DISCOVERY`. Claude Code then queries `/v1/models` at startup and adds the returned IDs containing `claude` or `anthropic`. Check that your custom names include one of those strings.

**Comment 4: model names.** Because the gateway's names don't match Claude Code's defaults, set `ANTHROPIC_MODEL` for the main session and `ANTHROPIC_DEFAULT_HAIKU_MODEL` for background traffic. Keep the built-in model IDs routed alongside the override names, since some background sub-calls request a built-in ID even when an override is set.